Wholesale orders at a bakery go through a Claude agent, and staff want a text whenever it pauses for approval. The developer has spent an hour hunting for a second opt-in string that switches notifications on.

No such string is listed. The feature is Claude Managed Agents webhooks, and its one required beta header is `managed-agents-2026-04-01`, the Managed Agents header. The remaining setup is an endpoint registered on the Claude Console's Webhooks page: an HTTPS URL on port 443 with a publicly resolvable hostname, subscribed to `session.status_idled`.

After verifying the signature, the handler fetches the session by ID, as in this Python SDK fragment:

```python
if event.data.type == "session.status_idled":
    session = client.beta.sessions.retrieve(event.data.id)
    notify_user(session)
return "", 204
```

Here `notify_user` is the bakery's own function. Webhooks are in beta on every model.